Publishing a skill in a Claude Team or Enterprise organization that doesn't require review places it in the organization's library, where everyone in the organization can install it. One check can still delay it. When the organization has security scanning turned on, the skill isn't listed for other people until it passes the scan, and that usually takes a few minutes.